`id` is the read-only identifier of an `anthropic_external_key` resource, the CMEK external key config in the Anthropic Terraform provider. It takes one of two forms: a tagged ID prefixed `ekey_`, or, on Claude Platform on AWS, an AWS KMS key's ARN. The resource has three other read-only attributes, which are `attachment`, `created_at` and `updated_at`.